**List of Compliance API events for External Storage?**

There are five in the activity feed at `GET /v1/compliance/activities`. External Storage here means a storage bucket that an organization owns and has registered.

- `org_external_storage_created`: the bucket was registered as External Storage.
- `org_external_storage_activated`: it was activated after passing verification.
- `org_external_storage_updated`: the organization updated it.
- `org_external_storage_draining`: it began draining because no workspace is left using it.
- `org_external_storage_deleted`: the organization deleted it.

Each of the five carries `external_storage_id`, a string with the tagged ID of the External Storage, which lets you follow one storage across its events. Request them by passing the names in `activity_types[]`.